**Q: One of our project tag keys got archived, but some projects still have a value for it. Can I keep adding values to it through the API, and what can I do with those projects?**

You can't add values. When the tag key is archived, the Add Project Tag Value endpoint of the Claude Admin API returns HTTP `400` with the error code `tag_key_archived`.

Projects that already hold a value for the archived key have two options: the value can be removed, or it can be sent back unchanged. Changing it to something else isn't allowed. A project's tags take `null` to remove a key's value. This behavior is part of the Admin API for project tags, in beta for eligible Claude Enterprise organizations.